**When agents or sandbox code can read a key**

In self-hosted Claude Managed Agents, agents can read the server API key if your own worker holds it in an environment variable. Take the key off the worker before replacing it, and replace your environment keys too. Sandbox code could also have read the environment key on workers of your own that use the sandboxing script `srt`. For those, redo the script and policy setup using the new archive's documentation, and replace the environment key afterward. An exposed key remains valid until it is replaced.